**Q: The API won't retry refusals for the model and platform we're on. We use a Claude SDK, and I'd honestly like to choose the backup models myself anyway. Is there something for us?**

That describes the intended user of client-side fallback, a beta feature for the Messages API. It's middleware inside the Claude SDK that resends a refused request to the next model on a list, and it's meant for SDK callers whose model or platform has no API-side retry. It also fits your second wish: you name the fallback models yourself, and you can keep each conversation on whichever model ended up answering by passing a per-conversation state object. Confirm that your model and platform are supported first. Where server-side fallback is available, prefer it, since it needs one request and the client-side route needs two.